**Q: Once my MCP App widget in Claude has timed out, announced a fallback key and been marked superseded, that's final, right? I was going to ignore the real server key if it turns up afterwards.**

No, use the late key. In the supersession pattern, copies of a widget compare election keys over a `BroadcastChannel`, and any copy that sees a younger sibling sets its `superseded` flag and disables itself. When the server's key (`createdAt` and `seq`) arrives in the `toolresult` event after your fallback timeout, do three things:

1. Adopt the server key in place of the fallback value.
2. Recompute `superseded` against the peers you have already heard from.
3. Announce again, so that siblings update their view of this instance.

The recomputed result may flip the instance back to live, so your render code has to handle that direction too.